**Q: I expected the top-level `usage` on a fallback response to be the grand total for every model that tried. The numbers look too small. Bug?**

It's working as designed. With server-side fallback on the Claude API (beta, header `server-side-fallback-2026-07-01`), which retries a refused request on another model, the top-level `usage` counts cover only the attempt that produced the message you received. They never sum tokens from different models. The per-attempt record is `usage.iterations`, which has an entry for each attempt with its model and token counts. If `claude-fable-5` read 535 input tokens and declined, and the fallback model read 412 and wrote 264, the top level shows 412 and 264, while the 535 appears only inside `usage.iterations`.